**Q: We want to move off our Standard and Premium seats and onto Claude Enterprise's usage-based billing. Who handles that?**

Reach out to your Anthropic Contact, or to Anthropic's Sales team at claude.com/contact-sales. Either is the route for an organization on an older seat-based Claude Enterprise plan (Standard and Premium seats with per-seat usage limits) that wants to migrate. On the usage-based model, the seat fee covers access only, there are no per-seat usage limits, and all usage is billed separately at standard API rates. Until the migration happens, your seat types, usage limits, and usage credit options stay as they are. The seat-based model can't run past your next contract renewal, so keep that date in mind when you get in touch.